An independent bookstore lets an agent on Claude Managed Agents draft the weekly newsletter, but the owner wants the final word before the agent's send-to-all-subscribers tool runs. The developer first tried typing "yes, go ahead" into the chat, which only sends an ordinary message.

The answer to a tool call that paused for approval is a separate event, `user.tool_confirmation`. The application sends it to `POST /v1/sessions/{id}/events`, and it either approves or denies the call, so the owner's Send and Hold buttons both map to it.

A call pauses for approval in two cases: under `always_ask`, and under `auto` when the server reached no determination. The bookstore's approval screen therefore still has work to do if the tool uses `auto`. While the confirmation is outstanding, the session can be idle with `stop_reason: requires_action`.